When a Claude tool parameter has a fixed set of choices, such as a temperature scale, the Anthropic Java SDK allows the field of the tool class to be a Java enum. The code that does the tool's work can live in the same class and hand back a simple result object. A `static class GetWeather` built this way declares `public Unit unit` and an `execute()` method that produces a `Weather`.

```java
enum Unit { CELSIUS, FAHRENHEIT }

static class Weather {
    public String temperature;
    public Weather(String temperature) { this.temperature = temperature; }
}

static class GetWeather {
    public String location;
    public Unit unit;

    public Weather execute() {
        double celsius = 300.0 - 273.15;
        double value = unit == Unit.CELSIUS ? celsius : celsius * 1.8 + 32.0;
        return new Weather(String.format("%.0f", value));
    }
}
```